A business that calls the Claude API both for itself and for its end customers may wonder whether its own usage needs a separate organization. Its Anthropic account team can answer that, and Anthropic support can when there is no account team. The business's own traffic needs no per-customer record in either case. Those records, called user profiles, are for end customers and get created in whichever organization serves them.